`CLAUDE_CODE_ATTRIBUTION_HEADER` is the Claude Code environment variable for the attribution block, the part at the start of the system prompt that carries the client version and a prompt fingerprint. The value `0` makes Claude Code omit that block. On a direct connection to the Anthropic API, caching is unaffected whether the block is present or not. One exception applies: in some direct-connection setups, Claude Code keeps the block on auto mode classifier requests even with `0` set.

```bash
export CLAUDE_CODE_ATTRIBUTION_HEADER=0
claude
```